Which comes first when Claude Opus 4.8 thinks too little on a demanding workload: a prompt edit or a settings change? If the job is running at `medium`, change the setting first by increasing the effort parameter, which governs the balance of intelligence and token spend. Asking for the thinking directly in the prompt still has a place, and that place is the case where you require finer control.